**What do I actually get inside the Senior Digital Skills Class plugin if I add it to Claude? Is it a bundle of separate pieces?**

The plugin includes one component, a skill named `senior-digital-skills`, which is the only item under "What's included" on its Claude marketplace listing. That skill's description says it is for planning, funding, running and measuring a hands-on digital-skills class for older adults. The topics it names include phone basics, QR-code menus, parking and transit apps, wallet passes and tickets, store and restaurant apps, and video calls. Senior Digital Skills Class is the name of the plugin, made by Lex from SigmaStudioz, while `senior-digital-skills` is the name of the skill within it.